Picture a deploy job that sets the GitHub repositories Claude may write to from Slack, followed an hour afterward by a colleague editing the same list in claude.ai. The colleague's edit stands, because it came last. Reverse the order and the job's update prevails instead. This later-change-wins rule governs the repository lists of a Claude Tag Bundle, and it applies because nothing locks those lists against edits in claude.ai, even when manual changes are limited. The job would call the Claude Tag API, which is a beta restricted to Claude Enterprise organizations.